Giving agents on a self-hosted Claude Managed Agents server the ability to search and read the web starts with a check and ends with a configuration edit. The check is whether the inference provider supports the web tools you want, `web_search`, `web_fetch` or both. The edit goes in the YAML settings file, where `enabled: true` is nested beneath a `web_tools:` key, and is followed by applying the change. In dotted form, the setting is `web_tools.enabled: true`.

```yaml
web_tools:
  enabled: true
```